**Q: With Enterprise Data Controls on Claude Platform, what knobs do I actually have over our data?**

You have two additional controls on Claude Platform: you can use a customer-managed key, and you can turn off Anthropic Human Review.

What stays the same is the storage location. Enterprise Data Controls keeps the workspace on Anthropic-managed storage, where Anthropic stores encrypted copies of the workspace's prompts and responses. For that reason the workspace isn't on Enterprise Frontier Safeguards (EFS). EFS, which is in beta, writes Sealed Safety Data to storage that your organization owns, and that is what makes it Zero Data Retention (ZDR).